# AI Fluency and the 4D Framework

Claude Academy's course "AI Fluency for small businesses" is written for owners who want to bring AI tools into the way their business operates. It starts from a definition: AI Fluency is the ability to use AI in ways that are efficient, effective, ethical and safe. Efficiency is only one of the four qualities, so speed alone does not satisfy the definition.

AI Fluency rests on the 4D Framework, which names the four competencies at the heart of effective AI collaboration:

1. Delegation
2. Description
3. Discernment
4. Diligence

The course pairs these competencies into two loops, and each loop has its own job.

**The Delegation-Diligence loop** joins the first and fourth competencies. It guides responsible choices about when to use AI and how to use it. An owner who is weighing whether AI belongs in a given task is working in this loop.

**The Description-Discernment loop** joins the second and third competencies. It raises the quality of outputs through back-and-forth collaboration with the AI. An owner who is refining a draft with the AI over several exchanges is working in this loop.

The opening lesson of the course introduces the framework and both loops as key takeaways. The lesson that follows teaches the 4D Framework itself.